**Which Claude plans let me use cloud environments in Claude Code? I'm on Pro and assumed this was a business-only thing.**

Your Pro plan is enough. Cloud environments in Claude Code apply to cloud sessions, and cloud sessions are available on the Pro, Max, Ultra, and Team plans. Enterprise is the one plan with an added condition: an Enterprise user needs a seat that includes Claude Code.

A cloud environment is the configuration that a cloud session runs in, covering things such as network access, environment variables, and a setup script. Because environments belong to cloud sessions, the plan requirement is the same for both. If a colleague on an Enterprise plan can't start cloud sessions, check whether their seat includes Claude Code.